Removing content from a website is the best way, according to Anthropic, for a site owner to ensure that the content won't appear in Claude outputs when Claude searches the web. The method is applicable to all content types. It is one of several ways to block or remove websites from Claude web search, alongside password protection, the `noindex` tag, robots.txt rules for images and video, and disallowing Anthropic's bots, and it is the one that Anthropic ranks first.